Max thinking effort was not recommended for computer use in the Claude 4.6 model guidance of Anthropic's May 13, 2026 article "Best practices for computer and browser use with Claude." In Anthropic's testing it gave no accuracy benefit over high while further increasing output token cost. The stated reason was that UI tasks are primarily perceptual rather than deeply logical, so the extra reasoning budget goes unused or leads to overthinking. Anthropic cautioned that this advice will change as models evolve.